**Shared user profile in a mixed product**

The shared user profile that can cover a non-promptable offering's end customers on Claude Platform doesn't extend to a promptable offering in the same product. Under Enterprise Frontier Safeguards (EFS), the ban on sending promptable traffic under a shared user profile holds even if one product has both kinds of offering. End customers (your own customers) of the promptable offering still need a single user profile each, or two if they serve Claude to their own customers.